**Q: If I set the content token cap on Claude's web fetch tool, that's a hard ceiling on anything it pulls in, PDFs too. Right?**

No, on two counts. The `max_content_tokens` option on `WebFetchTool20250910` in the Claude Messages API sets the maximum number of tokens used by including web page text content in the context. Anthropic's reference states that the limit is approximate, so it is not an exact ceiling. It also does not apply to binary content such as PDFs. The option is an optional number or null, and its minimum value is 1.

```json
{
  "type": "web_fetch_20250910",
  "name": "web_fetch",
  "max_content_tokens": 5000
}
```

With this setting, fetched page text is held to roughly 5000 tokens, while a fetched PDF falls outside the limit.